Four identifiers from the Anthropic setup are sitting in the notes of a developer who builds a moving company's quote-letter writer on Amazon EKS. The token file is mounted, and the question is how to hand those identifiers to the container.

For Workload Identity Federation (WIF), which exchanges the pod's identity token for Claude API access, each ID has its own environment variable, set under the container's `env` in the Pod spec:

```yaml
env:
  - name: ANTHROPIC_FEDERATION_RULE_ID
    value: fdrl_...
  - name: ANTHROPIC_ORGANIZATION_ID
    value: 00000000-0000-0000-0000-000000000000
  - name: ANTHROPIC_SERVICE_ACCOUNT_ID
    value: svac_...
  - name: ANTHROPIC_WORKSPACE_ID
    value: wrkspc_...
```

The shape of each value shows where it belongs. A federation rule ID starts with `fdrl_`, an Anthropic service account ID with `svac_` and a workspace ID with `wrkspc_`, while the organization ID is a UUID. `ANTHROPIC_WORKSPACE_ID` is required when the federation rule covers multiple workspaces.